**Three credentials that clear the cross-organization 403**

In Claude Code and the Claude Agent SDK, a conversation from another organization can return a 403 error. Start by unsetting any key or token from a different organization, since it can override your other credentials. Then authenticate as the organization the conversation came from:

* **Sign-in:** on your own machine.
* **Workload Identity Federation settings:** in a workload such as a CI job or a server.
* **A Developer API key:** when you have no sign-in or federation settings for that organization.